A secret manager or key management service, once configured for a self-hosted Claude Managed Agents server, adds two kinds of destination: the service itself and the services that issue the server's credential for it. Other optional destinations follow the same pattern of appearing only after configuration. They are an OpenTelemetry collector, the identity providers that you list for single sign-on, and any other service that you configure the server to call.